**How do I unhook one Slack workspace from Claude Tag? I assume I can just reconnect later and everything will be there.**

Don't count on that. On the Claude Tag admin page, open the Slack page (the organization-wide root of your scopes), go to its `General` tab, and look under `Connected workspaces`, where each paired workspace has its own `Disconnect`. As soon as you use it, deletion of that workspace's Claude Tag data begins. Your access bundles, which hold the credentials and repository grants that Claude Tag uses, are kept. Because deletion starts right away, read Anthropic's guidance on disconnecting a workspace before you click.